**An MCP server stopped connecting after Claude Code 2.1.287**

Signing in is one example of why an MCP server might prompt the user with a URL. Claude Code began supporting such URL prompts in version 2.1.287, for servers on the 2025-11-25 protocol. The update came with a warning: a server may no longer connect afterward. If that happens, the remedy is to open that server's MCP config entry and add `"bareElicitationCapability": true`.